A first-line sales manager at a cybersecurity reseller has eight reps and a Monday meeting about open deals. He suspects some deals have gone quiet, but finding them means clicking through every record.

Among the commands that Anthropic describes for sales teams using Claude, one does this sweep:

```
/sales:pipeline-review
```

The command pulls the team's open opportunities and flags three kinds of problem. The first is stalled deals. The second is stage-age outliers, that is, deals whose time in a stage stands apart from the rest. The third is missing next steps.

With those flags in hand, the manager can spend Monday's meeting on the opportunities that were marked. Pipeline review is also one of the ready-made skills that Anthropic lists for Claude's Sales plugin.